The `creating-financial-models` skill in Anthropic's claude-cookbooks repository defines four kinds of output for its Monte Carlo simulation, which runs thousands of scenarios to model uncertain inputs. The first is a probability distribution of valuations. The second is confidence intervals, for example 90% and 95%. A statistical summary reports the mean, median and standard deviation, and the risk metrics include value at risk (VaR) and the probability of loss.